For a genealogy app, the agent's whole job is to look things up online and query a records service through an MCP server. It runs on a newly installed self-hosted Claude Managed Agents server, the lookups aren't happening, and the developer's first idea is to deploy more workers, the processes that poll an environment for work.

More workers won't help, because MCP tools and web tools don't need a worker. Both features are off after installation, and each stays off until it is set up through a server setting. Before that, an agent naming an MCP server can't be saved, and an agent with the default toolset runs without web tools and reports no error. The developer should set up both on the server before creating the agent. Web tools also depend on the inference provider.